**Putting typing time to work in a study app**

Hana develops a tutoring app in which students open a textbook chapter and ask about it. She notices that students spend a few seconds composing each question while her backend sits idle.

Speculative prompt caching, a Claude API pattern from the Claude Cookbook (May 15, 2025), uses that idle time. Cache warming begins the moment the student starts typing and finishes in the background. When the question is submitted, the API generates its response from the warm cache. In Python with the Anthropic SDK's `AsyncAnthropic` client, Hana starts the warm-up as a background task and awaits it before sending the question:

```python
cache_task = asyncio.create_task(sample_one_token(client, [initial_message]))
# ... the student types ...
await cache_task
```

Here `initial_message` holds the chapter marked with `cache_control`, and `sample_one_token` is a helper that calls `client.messages.create` with `max_tokens` set to 1.